The `onboarding` skill of Claude for Manufacturing treats mining files as reading only: nothing from a file is acted on before the user's yes at Step 11, and the profile is written once, after approval. The setup summary then gives one line per file, stating what it was identified as, which step it fed and what it supplied, for example "`Fairview shifts 2026.pdf` — shift calendar; supplied the three shift start times (confirmed)." A file that was not identified is listed as unidentified.